Writing the renewal call for a museum audio-guide generator, a developer has the museum's refresh token but doesn't know what else belongs in the request. With Linked billing on Claude Platform OAuth (beta), the refresh is a JSON POST to `https://auth.claude.com/v1/oauth/token` with five fields. Anthropic's Python sample builds it like this:

```python
def client_assertion() -> str:
    return Path(os.environ["CLIENT_ASSERTION_FILE"]).read_text().strip()

request = {
    "grant_type": "refresh_token",
    "refresh_token": tokens.refresh_token,
    "client_id": CLIENT_ID,
    "client_assertion_type": "urn:ietf:params:oauth:client-assertion-type:jwt-bearer",
    "client_assertion": client_assertion(),
}
```

`tokens` is the customer's stored record and `CLIENT_ID` is the app's ID. The client assertion is a JWT from the company's identity provider for the app's **Expected audience**; it authenticates the app. The helper reads the file afresh each time a refresh request is built, and this happens before the sample saves the "on hold" mark that blocks a second send. Adding a `scope` parameter gets `invalid_scope`.